**Which requests can't include `remaining` once I'm compacting? All of them?**

Two kinds of request are affected when you pair task budgets with on-demand compaction (Messages API beta, `compact-2026-09-04`). The first is the request that sets the `compaction` parameter to ask Claude for a summary. The second is any request whose `messages` carry the returned `compaction` block. Sending `output_config.task_budget.remaining` on either kind returns a 400 error.

In practice, the block sits first in your history from the moment you swap it in, so the rule covers each turn that follows for as long as you resend the block. If your code fills in `remaining` automatically, make it skip the field on the summarize call and whenever a `compaction` block is in the request.